A maintenance planner reads a diagnosis claiming that the sister machine "has no bearing history." She remembers a bearing job on it last spring and wonders whether anyone actually checked.

The breakdown-diagnosis skill in Anthropic's Claude for Manufacturing plugin tells Claude to run its history searches as queries, in code, and keep what they return. There are two filters: one on the failed asset's ID, and one across every asset of the same model on the symptom's own words. The work orders each query returns go by number into the figures block, defined in the plugin's shared `computed-figures.md` file. A count such as "this asset has eleven prior records" is printed from the filter, and an absence names the filter that came back empty. The skill's reason is that both kinds of claim have been wrong when written from memory.